The DrugBank plugin for Claude, which connects Claude to DrugBank's Biopharma OS, has a tool list that goes beyond its query tools and its project and block tools. It also includes `create_monitor`, `monitor_block`, `list_monitors`, `pending_changes` and `adopt_fetch`. The Claude marketplace listing gives these five by name at the end of its list of tools.